# Decision guide: how firmly should a synthesized answer be worded?

The knowledge-synthesis skill in the enterprise-search plugin of anthropics/knowledge-work-plugins directs Claude to match an answer's phrasing to its confidence in the evidence. The following questions lead to the right register.

**What kind of query is it?** A status query calls for freshness to be weighted heavily. A policy or factual query depends on freshness less.

**How old are the results?** Material from today or yesterday supports high confidence about the current state, and material from this week supports good confidence. Results from this month earn only moderate confidence because things may have changed. Anything older than a month lowers confidence and should be flagged as potentially outdated.

**Do multiple fresh, authoritative sources agree?** If so, confidence is high and Claude makes a direct statement:

```
The team decided to use REST for the API redesign.
```

**Is there only a single source, or is the evidence somewhat dated?** Confidence is moderate. Claude names the basis and allows for change:

```
Based on the discussion in #engineering last month, the team was leaning
toward REST for the API redesign. This may have evolved since then.
```

**Is the data old, informally sourced or contradictory?** Confidence is low. In the skill's example, where ~~chat is the plugin's placeholder for a connected chat tool, Claude reports what turned up, admits what is missing, warns about age and points the user to people who would know:

```
I found a reference to an API migration discussion from three months ago
in ~~chat, but I couldn't find a formal decision document. The information
may be outdated. You might want to check with the team for current status.
```